**Will an image description from Claude show up as plain sentences or with formatting? I need to know what my UI has to render.**

Anthropic's sample is a useful guide, though it is one response and not a rule. Asked "What is in the above image?" about a sunset illustration through the Messages API, `claude-opus-5-6` replied with Markdown: bold labels such as `**Sky & Sun:**` followed by hyphen lists. All of it sits in a single block of type `text` in `content`. The fields after it read:

```json
{
  "stop_reason": "end_turn",
  "stop_sequence": null,
  "usage": {
    "input_tokens": 1030,
    "output_tokens": 350
  }
}
```

The request allowed `max_tokens` of 1024, and the description used 350 output tokens, finishing with `end_turn`. The input side came to 1030 tokens.